**Calling Get Session Resource with curl**

Get Session Resource, a Managed Agents beta endpoint, is called on the direct Claude API at `api.anthropic.com`. The shell variables `SESSION_ID` and `RESOURCE_ID` fill the path, and `ANTHROPIC_API_KEY` is sent as a Bearer token in the `Authorization` header:

```bash
curl https://api.anthropic.com/v1/sessions/$SESSION_ID/resources/$RESOURCE_ID \
    -H 'anthropic-version: 2026-10-21' \
    -H 'anthropic-beta: managed-agents-2026-04-01' \
    -H "Authorization: Bearer $ANTHROPIC_API_KEY"
```

The call retrieves the one resource that those two IDs identify.